# Default span content limit in Full content mode

The span content limit caps how much content one OpenTelemetry span holds under Full content, the Claude API tracing mode that includes prompts and responses. Its default is 0.75 MB per span. That amount fits a 200k-token context window of English text, and it stays below the 1 MB request limit that many observability platforms and proxies have. If you select a partner platform as the **Provider**, the Console sets a limit that the platform accepts.